**Q: Do I have to type a slash command to get the Marketing plugin to write a drip campaign?**

No. The email-sequence skill in the Marketing plugin, from Anthropic's knowledge-work-plugins repository, lists two triggers. The first is the command itself:

```
/email-sequence
```

Its argument hint is `[sequence type]`, which points to the kind of sequence you want. The second trigger is an ordinary request. Asking to create, design, build or draft an email sequence, a drip campaign, a nurture flow or an onboarding series also matches the skill's trigger. A message such as "draft an onboarding series for our new users" fits that description without any command.